**Q: I'd like my plugin's command to run npm but not have the whole shell available. Can I narrow that down, and does it work for MCP tools as well?**

Both are handled by `allowed-tools`, the optional frontmatter field that names the tools a legacy Cowork plugin command can use. Anthropic's create-cowork-plugin skill shows three patterns. The first lists specific tools. The second restricts Bash to specific commands, and `Bash(npm:*)` matches your npm case. The third names specific MCP tools in an array.

```yaml
# Specific tools
allowed-tools: Read, Write, Edit, Bash(git:*)

# Bash with specific commands only
allowed-tools: Bash(npm:*), Read

# MCP tools (specific)
allowed-tools: ["mcp__plugin_name_server__tool_name"]
```